**Linked billing: purpose, header, and limits**

Linked billing entered beta on November 17, 2026, under the beta header `user-profiles-billing-2026-10-01`. It let a developer's customers cover the Claude usage inside the developer's app through their own Claude organizations. The beta applied to customers whose organization pays Anthropic directly for API usage. Those customers had two controls in the Claude Console: setting a spend cap for the app and unlinking the app.